What should a status message say when two of five steps passed, one failed, one was skipped, and one was never checked? A developer building an agent that rebuilds a city transit map's data feeds wants the report to tell those outcomes apart, instead of a vague "mostly done, should work."

On Claude Fable 5, a progress-grounding prompt, one that ties each claim to evidence from tool results, sets a rule for every outcome on long autonomous runs:

```text
Before reporting progress, audit each claim against a tool result from this session. Only report work you can point to evidence for; if something is not yet verified, say so explicitly. Report outcomes faithfully: if tests fail, say so with the output; if a step was skipped, say that; when something is done and verified, state it plainly without hedging.
```

Under this prompt, the failed step is to be reported along with its test output, the skipped step is named as skipped, and the unchecked step is labeled unverified. The two verified steps are stated as finished, without qualifiers.